A cloud engineer at a furniture retailer already manages the encryption keys for her team's databases. She would like the data stored for a new Claude project to be encrypted with a key she manages as well.

The Claude API supports this through a customer-managed encryption key (CMEK). She first creates a key configuration with the External Keys API. She then passes its ID as the optional `external_key_id` parameter of Create Workspace (`POST /v1/organizations/workspaces`), and data stored for that Workspace is encrypted with the referenced key.

```json
{
  "name": "Catalog Assistant",
  "external_key_id": "ekey_01SDCCSbTxrXDpWc1phhtcfK"
}
```

Two conditions matter before she sends the request. CMEK must be enabled for her organization, or the field cannot be set. The field is also write-once: after a key is attached to a Workspace, it cannot be detached or replaced, so she checks the ID before submitting.